**After we move Claude Desktop to the Enterprise Admin Console, do people's sessions come across with their attachments and folders?**

The sessions do, and some attachments don't. With automatic import on, Claude Desktop 5.11492.0 or later migrates sessions from both the Claude tab and the Code tab, placed in their custom sidebar groups. Tasks keep their connected folders, and sessions in the Claude tab keep most attached files.

Files attached to Code sessions are not migrated. Some files attached in the Claude tab are left out as well, including configuration files such as `CLAUDE.md`, `.mcp.json`, and `.env`, and any files that a nearly full disk had no room for. Users set those up again after the move.